**Question.** After a refactor, my Ruby script stopped printing Claude's streamed reply. The token count still shows up, but the text loop outputs zero characters. Here's what I have now:

```ruby
message = stream.accumulated_message
puts message.usage.output_tokens
stream.text.each { |text| print(text) }
```

**Answer.** Your refactor reversed the order. In the Anthropic Ruby SDK, `stream.accumulated_message` waits for the end of the stream from `client.messages.stream`, which leaves it consumed, and `stream.text` yields nothing on a consumed stream. Whenever the text loop comes up empty, check whether an earlier line already read the stream to its end. Put `stream.text` first and `stream.accumulated_message` second:

```ruby
stream.text.each { |text| print(text) }
message = stream.accumulated_message
puts message.usage.output_tokens
```

With that order you get both the live text and the final usage.